The AI diligence statement, a written acknowledgment of AI's role in a piece of work together with the author's responsibility for the result, connects to Diligence in the 4D framework for AI Fluency. Anthropic's course "AI Fluency: Framework and foundations" includes a video about the importance of diligence, which gives background for anyone writing such a statement about work done with Claude or another AI tool.